Turning tasks off in a third-party (3P) deployment did not keep Claude from creating saved web pages in Code sessions once Claude Desktop v20.10192.0 shipped on 2026-12-29. In Code sessions running on the user's computer, Claude could make these pages, find them, and change them. They were called live artifacts, and an administrator who didn't want them gave `liveArtifactsEnabled` the value `false`.